**A clean start doesn't prove that access rules are right**

Seeing the server come up after an upgrade to self-hosted Claude Managed Agents 0.20.0 rules out only one of two authorization failures. The other is rules that permit more than they were meant to. Both failures come from carrying old rules and settings over unchanged. The deployments affected are those with their own authorization service, and they must revise its rules and their settings for 0.20.0.